Before leading an AI session for fellow teachers, technology integration specialist Wen made a checklist of materials to gather. She kept clicking around Claude Academy, unsure whether she had collected everything or had missed a file somewhere.

Her checklist needs three lines. The full AI Fluency for pK-12 Train the Trainer kit is made up of the deck, the facilitator guide, and the learner workbook. The first two are for Wen as the trainer. The third is for the people she trains, and it can be downloaded as a fillable HTML file or a printable PDF. Once she has the deck, the guide and the workbook, she holds the complete kit and can take it back to her building.